A data engineer named Kwame is writing a Claude Code slash command that scaffolds pipelines. His first draft asks seven questions at once, and one of them offers nine choices. He wants to know how far to trim. The interactive-commands reference in the plugin-dev command-development skill (anthropics/claude-plugins-official) recommends 2-4 options per question and 1-4 questions per call of AskUserQuestion, the tool that a command uses to gather the user's choices while it runs.

The reference advises against overwhelming the user with too many choices and suggests grouping related options. It also notes that an "Other" choice for custom input is provided automatically, so Kwame does not have to list every rare case. To meet the counts, he groups his nine choices into four or fewer and splits the seven questions across two AskUserQuestion calls, one with four questions and one with three.